**I'm building enterprise login for our MCP client, and I figured I'd implement SEP-990 line by line since it's marked Final. That means it's the definitive version, right?**

Not quite. SEP-990, the Model Context Protocol proposal created on 2025-06-04 for enterprise identity provider (IdP) policy controls during OAuth flows, did reach Final status. What that gives you is a preserved record of the design as it stood when accepted. Anything changed in the protocol after finalization doesn't appear in its text.

The authoritative requirements are in the current MCP specification and its changelog, so build against those. SEP-990 remains useful for understanding the design that was accepted, and where it differs from the current specification, the specification is the one to follow.